**Q: Mapping our Claude API routes to their retention terms. Which route do the programmatic tool calling terms attach to?**

They attach to `/v1/messages`, the Messages API endpoint, when it is used with the `code_execution` tool. Programmatic tool calling lets Claude call your tools from code running in a code execution container, and it requires that tool at version `code_execution_20260120` or later. For your map, the entry has three parts: not eligible for zero data retention (ZDR), not eligible for HIPAA, and data retained for up to 30 days because the feature is built on code execution containers. Record the tool condition beside the path, since the terms name the endpoint together with the tool.